**Deletion protection and edits to `slack` on a Claude Tag channel**

Deletion protection matters when someone edits the `slack` IDs of an existing `anthropic_beta_claude_tag_slack_channel` Terraform resource. Pointing those IDs at another Slack channel is a channel replacement. With protection off, the replacement removes the original channel from Claude Tag and deletes its sessions and memory. Nothing undoes this, so leave `slack` pointing at the channel it was written for. Claude Tag manages Claude in Slack, and its API is in beta for Claude Enterprise organizations only.